**Q: For a metrics dashboard I need each call's HTTP status, but the rest of my code still wants Claude's reply as a normal object. Can one request in the Anthropic Java SDK give me both?**

Yes. Prefix the HTTP method call with `withRawResponse()`, which works on any such call and exposes the status code, the headers and the raw body. The result is an `HttpResponseFor<Message>`, and its `parse()` method deserializes the response into the usual typed `Message`.

```java
AnthropicClient client = AnthropicOkHttpClient.fromEnv();

MessageCreateParams params = MessageCreateParams.builder()
    .maxTokens(1024L)
    .addUserMessage("Summarize today's build results")
    .model(Model.CLAUDE_OPUS_5_6)
    .build();

HttpResponseFor<Message> message = client.messages().withRawResponse().create(params);

int statusCode = message.statusCode();
Headers headers = message.headers();

Message parsedMessage = message.parse();
```

Send `statusCode` to your dashboard and pass `parsedMessage` to the existing code. `HttpResponseFor` and `Headers` are both in `com.anthropic.core.http`.